Before leaving for the weekend, a developer wants to start a long, costly eval of a data-analysis agent built on Claude. Last time, requests were slow and failing throughout, and nobody was around to notice until the round was spent.

The `/claude-api hillclimb` workflow, which scores each change to an app on a fixed eval, calls for a canary before any unattended or expensive pass. The canary is a single case run ahead of the rest. Its error and latency profile is compared with the baseline's, the baseline being the starting round.

If the canary looks degraded, the pass is held rather than burning the round. Like the workflow's other pre-pass gates, the canary costs at most one case, while a full pass costs all of them. The developer runs one analysis case, checks it against baseline, and launches only if it holds up.